Ingrid looks after the Linux workstations in a genomics group. Her plan was to roll out one new settings file to all of them tonight, locking Claude Desktop to the group's inference provider, and to upgrade the app over the following week.

The order needs to be reversed. On Linux, Claude Desktop reads its managed configuration from `/etc/claude-desktop/managed-settings.json`. The key that she wants, `deploymentMode`, restricts a device to the organization's connection (`3p`) or to standard claude.ai sign-in (`1p`), and it requires Claude Desktop 4.16336.0 or later. An earlier version treats `deploymentMode` as a key that it doesn't recognize. Ingrid therefore updates each workstation first, and adds `deploymentMode` to that workstation's file only after the device has updated, together with a connection in the same file if she uses `3p`.